What you do once the first Argo CD sync finishes depends on who creates the certificates for your MCP tunnel stack in Claude Enterprise. If you brought your own certificate authority (CA), turn the setup component off with `setup.skip: true` in the chart values, then run another sync. If you went with a setup token, later syncs don't depend on it, because the component calls no API after it has succeeded once.